Parents at an online school meeting get confused when their microphone suddenly goes quiet without their touching anything. Elena wants the app to tell them whether they did it or the person running the meeting did.

In the Zoom Video SDK for Web, the `current-audio-change` event, which fires when local audio state changes, has an optional `source` field that shows who caused the change. The value `active` means a user action. `passive(mute all)` means the host muted everyone, and `passive(mute one)` means the host muted this user alone. Plain `passive` means the host unmuted the local user.

```javascript
client.on('current-audio-change', (payload) => {
  if (payload.source === 'passive(mute all)') { /* host muted all */ }
  if (payload.source === 'passive(mute one)') { /* host muted you */ }
});
```

Elena shows a notice for the host-caused values and stays silent for `active`.